**The confirmation builder is now pasted into two branches of my Claude Managed Agents stream loop, once for agent tools and once for MCP tools. Any tidy way to share it in Java?**

Pull it into a `BiConsumer<String, Boolean>` that accepts the tool-use ID and a yes/no flag. When the flag is true it sends `Result.ALLOW`, and otherwise `Result.DENY`:

```java
import java.util.function.BiConsumer;

BiConsumer<String, Boolean> confirm = (toolUseId, allow) ->
    client.beta().sessions().events().send(session.id(), EventSendParams.builder()
        .addEvent(BetaManagedAgentsUserToolConfirmationEventParams.builder()
            .toolUseId(toolUseId)
            .result(allow
                ? BetaManagedAgentsUserToolConfirmationEventParams.Result.ALLOW
                : BetaManagedAgentsUserToolConfirmationEventParams.Result.DENY)
            .build())
        .build());
```

Each branch then answers a paused call with `confirm.accept(call.id(), approve(event))`, where `call` is the tool-use event. You write `approve` yourself: it asks a person or applies your own rule, and it denies when nobody is attending the run.